Most descriptions of giving files to a Claude Managed Agents session (beta) begin with a Files API upload. One supported platform does not follow that step: when sessions run on Amazon Bedrock, files reach them with no Files API involved. A developer moving a file-based agent to Bedrock should not assume that the upload-then-mount code carries over, and should follow the guidance on Claude Managed Agents for Amazon Bedrock instead.